Open window, the `/admin` button that starts scoring in Anthropic's Agent Battle Minecraft workshop, can be clicked a second time to correct a mistimed start. If the host opened the scoring window too early or too late, clicking it again restarts the clock from that moment. The HOST.md runbook attaches a warning: re-opening drops any scores posted before the new window started, so results earned under the earlier window no longer appear.